Someone who serves several clients but finds matter workspaces turned off in the litigation-legal plugin is advised to re-run `/litigation-legal:cold-start-interview --redo` and choose a private-practice setting. An in-house practice with a single client needs no change, because the plugin works from practice-level context automatically. This is the message Claude is instructed to give, in place of an error, when `Enabled` shows `✗` under `## Matter workspaces`. The instruction comes from the `matter-workspace` skill in Anthropic's claude-for-legal repository.